**Where to enter a Claude gift code**

A person holding a gift code for Claude does not have to go through the "Redeem your gift" button in an email. The code can be typed in on a redemption page on the web, which redeems the Claude gift subscription directly. That page is found at claude.ai/gift/redeem, and it serves as a second route alongside the gift email or link.